**The Deprecated feature state in MCP**

Deprecated is a state that an individual feature of the Model Context Protocol (MCP) specification may be given under the feature lifecycle and deprecation policy. A Deprecated feature remains part of the specification, but it is scheduled for removal. The marker applies to a single feature and is additional to the Draft, Current and Final markers, which describe whole revisions of the specification.